# Design note: one MCP elicitation form for Claude chat and cloud sessions

**Context.** Our remote Model Context Protocol (MCP) server, on specification version 2026-07-28, creates tickets. It asks for details through an elicitation form, which Claude builds from our schema during the tool call. People use it from chat and from Claude Code cloud sessions.

**Who sees it in the cloud.** Claude Code on the web (claude.ai/code) shows the form to the session's owner while the session is open. Threads in Claude Code projects, on the web or in the desktop app, show it to the project owner with the thread open. Cloud sessions in the mobile apps' Code tab show it to the session owner with the session open. Project threads and mobile sessions must run on infrastructure that Anthropic manages, and both follow the form and time limits of Claude Code on the web.

**Decision 1: flat schema.** We use only types and string formats that the specification allows. In chat, Claude can refuse others, nested objects included, and the call can then fail.

**Decision 2: no `date`, `date-time` or multi-select fields.** A mobile cloud session can't be expected to return `accept` for them, so we'd face `decline`, `cancel` or no second call. We test at claude.ai/code, since Android cloud sessions don't always show a form or link.

**Decision 3: tolerant parsing.** Chat can omit an empty optional field from `content`, return an empty string for a cleared text default, and return `false` for an unticked checkbox. A missing boolean and `false` both mean no. Booleans stay out of `required`, which Claude handles differently from place to place.

**Decision 4: server-side validation.** Chat checks `required`, lengths, ranges, item counts, choices and string formats, and we validate every answer again.